Yuki manages a translation project that has its own Workspace in her company's Claude Console. She needs to be in charge there, but the company's administrator hesitates, thinking the only way is to make her an administrator of everything.

The Claude Console layers its permissions so that this isn't necessary. Organization-level roles serve as a baseline, and Workspace roles can grant additional permissions on top. For example, a person who is a User at the organization level can be granted Admin permissions within specific Workspaces. Yuki can stay a User for the organization, where that role can only use the playground and view MCP tunnels, and receive Admin permissions in the translation Workspace. Making her an organization Admin would reach much further, since those Admins automatically get Workspace Admin permissions in all Workspaces.